The configured `model_id_prefix` can explain a `model is not supported` error on a self-hosted Claude Managed Agents server that uses `bedrock` as its inference provider. If the model has no Amazon Bedrock inference profile whose ID starts with that prefix, Bedrock is listing the model under another ID and the server doesn't find it when an agent is saved. The fix is to map the model ID, then restart your servers.